When a Model Context Protocol (MCP) server wants the user to supply information by visiting a URL rather than by filling in a client form, its `elicitation/create` request must include three values. It gives the destination in `url`, the reason for the interaction in `message`, and the explicit marker `mode: "url"`. None can be dropped, which differs from form-mode elicitation, where `mode` is optional. The 2026-07-28 MCP specification calls this parameter shape `ElicitRequestURLParams`.